**Why would an employment law setup begin its footprint questions by asking what my company sells?**

In the employment-legal plugin from Anthropic's claude-for-legal repository, Part 1 of the cold-start interview covers the footprint, meaning where the company has employees, and takes 2-3 minutes. It opens by asking what the company does, which the skill calls "the single most important context". Its reasoning is that a SaaS vendor, a hardware distributor and a services firm have completely different playbooks. Typing an answer is optional: you can paste a link to the company website, the "about" page, a Wikipedia article or the latest 10-K for Claude to extract from. One sentence also works, covering what you sell, to whom, and how (direct sales, channel, marketplace or subscription).